**Q: I'm in Bypass permissions mode, which I thought meant no prompts. Why does a Code session in Claude Desktop ask me before starting my dev server? We're on a third-party (3P) deployment.**

That prompt is intended. In 3P deployments, Claude Desktop v4.4212.0 (2026-10-29) changed Code sessions to ask for approval before starting a dev server from `launch.json` in Auto and Bypass permissions modes. It applies where shell commands are limited, either by Claude Code's sandbox or by deny or ask rules in managed settings. The sandbox is the default on macOS, Linux and WSL, so you can see the prompt on those platforms even when your managed settings contain no such rules.